**Q: How do I position a participant, a picture and a web view as layers in a Zoom App, and how do I take them off again?**

The Layers APIs in the Zoom Apps SDK (`@zoom/appssdk`) have a drawing method for each. Per the API reference in the Zoom plugin for Claude, all three take `x`, `y`, `width`, `height` and `zIndex`, plus one option saying what to draw: `participantUUID` for `drawParticipant`, `imageData` for `drawImage`, and `webviewId` for `drawWebView`.

```javascript
await zoomSdk.drawParticipant({ participantUUID: 'uuid', x: 0, y: 0, width: 640, height: 480, zIndex: 1 });
await zoomSdk.drawImage({ imageData: canvas.toDataURL(), x: 0, y: 0, width: 1280, height: 720, zIndex: 0 });
await zoomSdk.drawWebView({ webviewId: 'my-view', x: 0, y: 0, width: 400, height: 300, zIndex: 2 });
```

The clearing methods include `clearParticipant`, which takes a `participantUUID`, and `clearImage`, which takes an `imageId`.

```javascript
await zoomSdk.clearParticipant({ participantUUID: 'uuid' });
await zoomSdk.clearImage({ imageId: 'id' });
```